To see how Claude Opus 4.6 has been integrated into actual products, viewers can watch Shortcut and Hex each demonstrate their own integration live, with what Anthropic calls real workflows and real results. These two demos are part of the on-demand webinar "Building Products on Claude Opus 4.6 — A Customer Success Story with Shortcut and Hex."